**Q: Bootstrap endpoint is down when the Claude Office add-in tries to refresh its gateway token. Does it give up?**

It keeps trying. A Claude Office add-in (Excel, PowerPoint, Word, or Outlook) whose LLM gateway configuration comes from a bootstrap endpoint calls that endpoint for a new token about five minutes before the declared expiry. If the call fails, the add-in tries again after about a minute, and then at growing intervals of up to 90 minutes, until a call succeeds.

During that period it also calls the endpoint before each message that a user sends, limited to at most once every 30 seconds. An active user therefore triggers extra attempts between the scheduled retries.